The `iss` (issuer) claim of a Claude Tag identity token, the signed JWT used in Federated agent access, has one value, which a verifier must match exactly, `/agents` path included:

```text
https://identity.anthropic.com/agents
```

Every Claude Tag organization shares this issuer. A matching `iss` and a valid signature therefore show only that Anthropic issued the token. To confirm that it belongs to the verifier's own organization, always check the subject (`sub`) or the `tenant` claim as well.